**From "scan every week" to a request body**

Asking an agent to repeat the same scan weekly comes down to a prompt, a cron rule, an agent and an environment. The prompt is a `user.message` inside `initial_events`, and the rule sits in `schedule`. Together with the required `agent` and `environment_id`, they form a CreateDeployment body in the Claude Managed Agents beta (`anthropic-beta: managed-agents-2026-04-01`):

```json
{
  "name": "Weekly compliance scan",
  "agent": "agent_abc123",
  "environment_id": "env_abc123",
  "async_tools": { "type": "enabled" },
  "initial_events": [
    {
      "type": "user.message",
      "content": [{ "type": "text", "text": "Run the weekly compliance scan." }]
    }
  ],
  "schedule": {
    "type": "cron",
    "expression": "0 20 * * 5",
    "timezone": "America/New_York"
  }
}
```